Whatever a person's own account cannot see stays out of Claude's reach as well. Within that boundary, Claude gets what the listing calls governed access to four kinds of company figures (actuals, budgets, forecasts and scenarios) along with the model logic that sits behind each number. These are the terms given on the Claude marketplace page for the plugin from Abacum, a business planning platform.